A developer works all day in an AI coding tool, while his colleagues use a chat assistant from another vendor. Their company's automations live on a separate platform, and he wonders whether its maker has thought about reaching people inside the tools they already use.

In the case of Tines, the idea was being explored at the time of Anthropic's case study. Stephen O'Brien, who leads the Product team at Tines, said: "Right now, one trend is MCP, and we're looking at how we might offer the connectivity power of Tines in more remote places, like Claude Code or third-party AI chat tools that teams have adopted." He described this as something Tines was looking at. The case study says the approach would help bring Tines' workflow automation to wherever teams are having AI conversations.